# Decision guide: which QuickBooks connector to use in Claude

**Does the retirement apply to you?** It does if you use the Claude connector named [Retiring] Intuit QuickBooks. Its marketplace listing says that it will be removed from the directory on Dec 22, 2026, and that it will stop working in January 2027.

**What work depends on it?** Check whether you rely on the retiring connector for any of the uses that its listing describes.

- You ask it to analyze profitability, cash flow or the health of your balance sheet.
- You benchmark your performance against similar businesses in your industry and region.
- You get fast read-only answers about payroll, such as payroll details, or about QuickBooks Capital, such as your loans and peer lending benchmarks.
- You add an employee or set base pay when the need arises.

The listing sums up the connector's purpose as turning financial data into decision-ready insights and also taking action on that data. Both kinds of work end on this connector when it stops working.

**Which replacement fits?** The listing draws one distinction.

- If you are an accountant, connect Intuit Accountant Suite [Beta].
- Otherwise, to keep using QuickBooks in Claude, connect Intuit QuickBooks.

Two of the names are easy to confuse. The connector being shut down carries the label [Retiring] in front of its name, while the general replacement is called Intuit QuickBooks with no label.